**Why the SSH host's AWS profile should be inference-only**

Any `aws` command that Claude runs during a Code session over SSH on a Linux or macOS host uses the same AWS profile that the session signs in with. For that reason, administrators of Claude Desktop on 3P, the third-party inference deployment, should limit the profile to inference access. It has to exist for every user on every host they connect to, although a host's launcher leads when `claudeCodeProcessWrapperEnabled` is turned on. The host's profile is matched by name to the value of `inferenceBedrockProfile`.